The 2026 State of AI Agents Report surveyed organizations on the measurable outcomes they expected from AI agents over the next 12 months, and four answers fell at the bottom of the list. Revenue growth or new revenue streams drew 29% of respondents, faster time-to-market for products or services 27%, stronger compliance or risk management 23%, and creation of new products, services or business models 19%.